A site reliability engineer, browsing the Claude marketplace one afternoon, wants Claude to be able to look at her team's logs and open incidents while she debugs. She comes across the Dynatrace MCP Server plugin and wonders whether it fits.

On paper it covers her need. The Dynatrace MCP Server gives access to Dynatrace observability data, which its listing spells out as logs, metrics, problems and vulnerabilities. It reaches that data through DQL, the query language its tools work with, and through Dynatrace Intelligence.

The catch is the label at the front of the description: "[DEPRECATED]". The listing warns that the package is deprecated and no longer maintained. She should therefore look at the replacements it names: Dynatrace-for-AI + dtctl for local development, or the Dynatrace Remote MCP Server for agent-to-agent use cases.